**Q: One patent on our list has an RE number. How does the ip-legal freedom-to-operate triage handle a reissue?**

The `fto-triage` skill in the ip-legal plugin of Anthropic's claude-for-legal repository says that a reissue patent, marked by the `RE` prefix, is treated as a utility patent with two added flags: one for §252 intervening rights and one for the recapture rule.

`RE` also appears, with `D` (design) and `PP` (plant), among the prefixes that the skill tells Claude to flag and route out rather than claim-chart. The reissue differs from those two in being treated as a utility patent, since design patents aren't analyzed in this triage and plant patents are out of scope. Where anything is uncertain, the skill flags it and patent counsel decides.